**Q: So my batch job prints COMPLETED on both old and new code for every new input. That's a match, and those inputs count toward the proof, right?**

They do not count on that basis. In the Code Modernization plugin's `modernize-verify` command, a fresh input (one that development did not use) counts only through a non-empty output that differs from every development output. Status lines such as COMPLETED repeat by nature, so they do not count. The check needs the real outputs: records, reports or responses.

Once the outputs are listed in `fresh-cases.json`, the command compares them with this call, where `$system` is the system's name:

```
python3 "${CLAUDE_PLUGIN_ROOT}/scripts/compare.py" analysis/$system/equivalence/fresh-cases.json --out analysis/$system/equivalence/FRESH_EQUIVALENCE.json
```